A continuous-improvement engineer missed Monday's meeting and wants the plant's numbers for 31 August rather than for whichever day comes up by default.

The morning-plant-pulse skill in Anthropic's Claude for Manufacturing plugin computes its figures with `pulse_compute.py`, and the `--day` flag names the production day:

```
python3 -I ../scripts/pulse_compute.py --exports exports --out pulse-output \
  --day 2026-08-31
```

`--exports` is the folder of plant exports and `--out` is where results are written. The optional flags are `--day`, `--profile`, `--rates`, `--diagnoses`, `--manifest`, `--run-time` and `--tz`. If he leaves out `--day`, the engine takes the `Production day` named in the plant context. Failing that, it takes the latest day that the plan, output and downtime exports all cover. Either way, it says which one it used.